A ShipHero user who wants to check warehouse activity, or act on it, without leaving Claude needs a link between Claude and the ShipHero account. The Claude marketplace on claude.com lists a plugin for this purpose. Once Claude is connected to the account through it, ShipHero operations can be managed from Claude. That plugin is called ShipHero MCP.